**Q: I'm reading the config in anthropics/commerce-agents and found `append_only_history`. What is it for?**

It selects the turn loop that the agent runs, based on the generation of Claude model in use. The deployment guide in the anthropics/commerce-agents repository (`docs/deployment.md`) lists three behaviors of models after Claude 5.0. They sign their thinking over the conversation that came before it. They refuse a forced `tool_choice`. They return any text written beside a tool call as a hidden thinking block. For these models the config's `append_only_history` is true, and that value picks the loop. The repository's default turn models, `claude-sonnet-5-5` for the shopping agent and `claude-opus-5-5` for the merchant agent, are both 5.5 models, while earlier models get the other loop.